# Design Note: Organization and Workspace Settings in the Anthropic Terraform Provider

The beta provider `anthropics/anthropic` has two arguments that look like a pair, `organization_id` and `workspace_id`. They behave differently, and the behavior depends on the platform.

## On the Claude API

`organization_id` must be present, and it can be set only in the provider block. We pass it through a declared variable.

`workspace_id` is optional. Setting it does not point the provider at a workspace, because that choice comes from the credential. When the argument and the credential name different workspaces, the provider stops. We therefore treat the argument as a check: a run with a credential from another workspace halts.

There is one case in which the argument does select. Starting with provider 0.2.0, an API key with no workspace scope operates in the workspace that `workspace_id` identifies. This applies to ordinary API keys and excludes Admin API keys.

## On Claude Platform on AWS and Claude Models on Google Cloud

Here `workspace_id` is part of the settings to supply. With the referenced variables declared as strings, the AWS block is:

```hcl
provider "anthropic" {
  platform       = "aws"
  aws_region     = var.aws_region
  aws_account_id = var.aws_account_id
  workspace_id   = var.workspace_id
}
```

For Claude Models on Google Cloud (Anthropic managed) it is:

```hcl
provider "anthropic" {
  platform             = "google_cloud"
  google_cloud_project = var.google_cloud_project
  workspace_id         = var.workspace_id
}
```

Neither block contains `organization_id` or `profile`, since both platforms refuse them. Authentication uses the AWS or Google Cloud credentials, and the resource selection is narrower, so our configurations for these platforms must be checked against what each one offers.